A solo founder running a knitting-pattern generator copies a troubleshooting checklist from a friend at a large company. Half of the steps say to make a kind of credential that the founder can't create anywhere.

The founder's account is a standalone Claude Console organization, meaning one with no parent organization. Such an organization cannot create a Compliance Access Key (`sk-ant-api01-...`), so any Compliance API fix that requires one doesn't apply. That includes the fix for a 403 on organization data, which is a new Compliance Access Key with `read:compliance_org_data` selected.

One route on Claude Platform does work: the Activity Feed at `GET /v1/compliance/activities`. The founder can query it with a Console Admin API key (`sk-ant-admin01-...`), provided that key was created while the Compliance API was enabled. A key made while it was not enabled lacks the `read:compliance_activities` scope and receives a 403.